**Q: I'm writing one HTTP middleware that tags each Claude request with the customer's user profile ID. On which cloud platforms is a header enough?**

Four of them read the ID from the `anthropic-user-profile-id` header: Claude Platform on AWS, Claude Models on Google Cloud (Anthropic managed), Claude Models on Google Cloud (Google managed), and Claude in Microsoft Foundry deployments that are hosted on Anthropic.

Foundry has a precondition. The header works only once the organization holding your Foundry resource is linked to the Claude API organization that creates your user profiles. Before then, a request carrying the ID of one of those profiles gets a `400`.

Keep Amazon Bedrock out of that middleware. It ignores the header and expects `user_profile_id` in the request body.